To keep one person from ending up in HubSpot twice, an address such as `Sarah.Lin@acme.com` should be converted to `sarah.lin@acme.com` ahead of the search. A lookup can still miss an existing record, so the business owner should also hear about any new contact before it is written, which gives them a chance to spot the mistake. Lowercasing every time and announcing first are both instructions that Claude receives from `crm-autopilot`, a skill in Anthropic's small-business plugin.